An assistant principal comparing two reading lesson plans notices that one ends with a disclaimer and the other does not. She asks what would cause the difference.

Under the `k12-lesson-plan-creation` skill in Claude for Teachers, it depends on whether the Learning Commons Knowledge Graph was connected. That connector gives Claude access to academic standards across all 50 states and the progressions beneath them. For English language arts (ELA), the skill points Claude to "Step 2 — Ground in standards" in SKILL.md, which has two paths. If the Knowledge Graph is connected, Claude uses the ELA part of `references/learning-commons-kg.md`. If it is not, Claude proceeds from best knowledge and adds the disclaimer footer.

A plan carrying that footer is therefore one whose standards grounding came from Claude's best knowledge rather than from the Knowledge Graph.